**How a header added by the browser leads to a 401**

Browsers add an `Origin` header to requests, so a Claude API call made from a web page can include one that the developer never wrote. If the organization or workspace has a setting that blocks direct browser requests, such a call is turned away with status 401. Its message begins `CORS requests are not allowed for this Organization`. The credential is fine in this case, and changing the browser request won't clear it; the call belongs on your back end.